A customer-support agent for an online bike shop fails on a model request in its main conversation. The developer's cleanup code assumes everything died and marks the refund lookups as cancelled, yet results keep arriving.

The shop uses Claude Managed Agents (beta) with async tools, where scripts make the agent's calls. On the primary thread, the two documented causes of `model_request_failed_error` are stops and don't end scripts. Each is an `exhausted` error from a model request, meaning a `session.error` event whose `retry_status` has the type `exhausted`.

After such a stop, new calls can run, and the next message leaves scripts open. The scripts continue with no time limit, and the thread stays `running` while they work, so runtime accrues. The cleanup code should keep tracking the lookups. If the developer wants them ended, the way to do it is to interrupt the agent.